**`DELETE` requests repeated after a failure**

`DELETE /v1/organizations/plugins/{plugin_id}/installation_settings/{target}` removes an installation setting, and `DELETE /v1/organizations/plugins/{plugin_id}` removes a plugin, in the Claude Enterprise Plugins API. After a `500`, a `503`, or a lost response, the first attempt may still have worked. If it did, a second attempt returns `404`. Count that `404` as success, provided the IDs in the request are correct.